An artifact and a version of that artifact are identified separately in the Claude Compliance API's metadata. A value shaped like `claude_artifact_version_abc123` refers to the artifact version, whereas one shaped like `claude_artifact_abc123` refers to the artifact. Both are strings, and both appear in the `ArtifactRetrieveResponse` object: the version's identifier is found in `version_id`, and the artifact's identifier is found in `id`.